**No JS runtime, so no `report.html`. Fallback for claude-api skill evals?**

You get a markdown table. The claude-api skill's eval report builders need `node` or `bun`, and when neither is installed the deliverable is a table computed from `results.jsonl`, the file of result rows that the runner writes. Its columns are the case, the split, and each variant's mean of the primary metric, taken over reps (repeated runs of a case) whose status is ok. Those are the same numbers a report builder would have written to `trajectory/scores.tsv`. The paths to the trace files accompany the table so that individual transcripts can be opened. Writing your own HTML page is still off the table in this situation.